Priya maintains her team's Claude setup. A colleague building a C++ bot for Zoom sessions on a server asks her whether any Claude plugin covers that work. The partner-built Zoom plugin in the GitHub repository anthropics/knowledge-work-plugins does, through its video-sdk/linux skill at `partner-built/zoom-plugin/skills/video-sdk/linux/SKILL.md`. The skill gives Claude guidance for developing with the Zoom Video SDK on Linux: C++ headless bots, applications that capture and inject raw audio and video, custom UI integrations with Qt or GTK, and Docker support.

Its front matter marks it as not user-invocable and lists the phrases that trigger it:

```yaml
name: video-sdk/linux
user-invocable: false
triggers:
- linux video sdk
- zoom linux
- raw data linux
- qt zoom
- gtk zoom
- virtual audio linux
```

So Priya tells her colleague that this is not a skill to call directly, and that "zoom linux" and "qt zoom" are among its listed triggers.